Anyone who learns the address of Kwame's public endpoint could post a fake "meeting finished" message to it. As the backend developer for an events agency, he wants a way to tell genuine notifications from forged ones.

Zoom webhook signature verification confirms that a request actually comes from Zoom. It relies on two headers: `x-zm-signature`, which carries the HMAC signature, and `x-zm-request-timestamp`, which goes into the signed message. In the Zoom plugin's webhook server example, from Anthropic's knowledge-work-plugins repository, the `verifySignature` function begins by reading both and returns false if either is missing:

```javascript
const signature = req.headers['x-zm-signature'];
const timestamp = req.headers['x-zm-request-timestamp'];

if (!signature || !timestamp) {
  console.error('Missing signature headers');
  return false;
}
```

The check needs both values, so it stops there. In the example, a false result makes the `/webhook` handler answer 401 "Unauthorized", which is what a header-less forgery sent to Kwame's server would receive.